**My leftover eval failures span lots of small areas, but the prompt already has text for most of them. Is a breadth pass still the move?**

Those failures don't meet its conditions. In eval hill-climbing for a Claude-powered app, a breadth pass is a one-shot round that drafts minimal coverage for every uncovered dimension in parallel and applies it all at once. Root-cause categorization has to show two things first: about a dozen dimensions each contributing <=2 failures, and no coverage for any of them in the artifact you're tuning, here your prompt. You lack the second. If the content exists but Claude didn't reach it, the failure is structural, and the fix is reorganizing: consolidate duplicated facts, split a monolith file, or fix the routing.